Three status codes can appear on Claude API calls even when nothing is wrong with the key's validity: 400 or 403 for restricted calls, and 404 for a file upload or download. What these failures have in common is the place the request came from. They affect code running in a `limited` cloud sandbox, meaning one with restricted network access, in the Claude Managed Agents beta (header `managed-agents-2026-04-01`). The 400 and 403 restriction errors are solved by moving the call outside the sandbox, as is a 404 when another organization owns the key.